# Two Human Review Errors Compared: `approval_required` and `human_review_not_available`

Seven error codes are documented for the Claude API's beta Organization API, and all of them use HTTP status 400: `approval_required`, `human_review_not_available`, `invalid_tag_value`, `legal_attestation_required`, `organization_not_eligible`, `report_page_too_large` and `too_many_report_groups`. Since the status is identical across the set, the `error_code` carried in each error's `details` object is what tells them apart. Two of the seven concern the human review setting.

| | `approval_required` | `human_review_not_available` |
|---|---|---|
| HTTP status | 400 | 400 |
| Cause | Turning human review off needs Anthropic's approval for the organization, which the organization doesn't have | Human review can't be set as requested on this Workspace |
| Scope named | The organization | The Workspace |
| Next step | Contact Anthropic support to request approval | Follow what the error's `message` says to do instead |
| Details type | `BetaApprovalRequiredErrorDetails` | `BetaHumanReviewNotAvailableErrorDetails` |

The first error is about a missing permission from Anthropic, and it applies to switching human review off. The second is about a setting that cannot be applied to a particular Workspace, and a request that receives it has changed nothing.

Their details objects also differ in shape:

```
BetaApprovalRequiredErrorDetails
  error_code: "approval_required"
  field: string

BetaHumanReviewNotAvailableErrorDetails
  error_code: "human_review_not_available"
```

Only the approval error has the extra `field` property, a string that identifies which field in the request needs the approval.